A freelancer installs the same karaoke-night host bot for two venues, each billed through its own Claude API organization. The song-catalog prompt is identical, so she budgets for storing it once and reusing it at both.

Prompt caching does not work across that boundary. Caches are never shared between organizations, even when the prompts are identical, so each venue writes and reads its own entry. On some platforms, caches are further isolated by workspace inside one organization, which means that moving both venues under a single organization with separate workspaces may not produce sharing either.

Matching is also strict wherever an entry is reachable. The cache key is a cryptographic hash of the prompt up to the cache control point, the block marked with `cache_control`, and only requests with identical prompts can access that entry. Inserting a venue name before that point produces a different key.